Two hundred messages into a session, a SQL query assistant on `claude-opus-5-5` starts losing earlier reasoning. Reading the whole transcript for a stray edit would take the afternoon.

The Claude API narrows the search. With the `thinking-binding-controls-2026-08-01` beta header, responses carry `input_transformations`, and an entry with reason `prefix_binding_mismatch` marks a thinking block whose preceding content changed. Take the `path` of the first such entry:

```json
{
  "type": "thinking_dropped",
  "path": "messages.41.content.0",
  "reason": "prefix_binding_mismatch"
}
```

Compare `system`, `tools`, and `messages` up to that path with the conversation as it stood when the block was produced. The `path` is always the block's place as sent. The position in the 400 error can be lower than the array index when the history holds `role: "system"` messages or two same-role messages in a row. When every thinking block is listed, look at `system` and `tools` first.